# Code review: moving a skill upload script from Claude Platform on AWS to Microsoft Foundry

This change ports a call to Create Skill Version, the beta method that creates a new version of an existing skill. The original request, for Claude Platform on AWS, is correct:

```bash
curl https://aws-external-anthropic.$AWS_REGION.api.aws/v1/skills/$SKILL_ID/versions \
    -H 'Content-Type: multipart/form-data' \
    -H 'anthropic-version: 2026-10-21' \
    -H "Authorization: Bearer $ANTHROPIC_AWS_API_KEY" \
    -H "anthropic-workspace-id: $ANTHROPIC_AWS_WORKSPACE_ID" \
    -F 'files[]=@/path/to/file'
```

The author swapped in the Foundry URL, kept all the headers apart from renaming the key variable, and added a test that rejects any `SKILL_ID` of unexpected length.

**Comment 1: change the authentication header.** The Microsoft Foundry request carries its key in `api-key`, in place of the `Authorization: Bearer` header used on AWS.

**Comment 2: drop the AWS workspace line.** `anthropic-workspace-id` is one of three optional headers on this method, alongside `anthropic-version` (also a string) and `anthropic-beta` (an array of AnthropicBeta values). The AWS request sends it with `$ANTHROPIC_AWS_WORKSPACE_ID`, and the Foundry request below does not include it.

**Comment 3: remove the length test.** `skill_id`, the method's single path parameter, is a string that uniquely identifies the skill. Its format and length may change over time, so the test could one day reject a valid ID.

Suggested Microsoft Foundry version:

```bash
curl https://$ANTHROPIC_FOUNDRY_RESOURCE.services.ai.azure.com/anthropic/v1/skills/$SKILL_ID/versions \
    -H 'Content-Type: multipart/form-data' \
    -H 'anthropic-version: 2026-10-21' \
    -H "api-key: $ANTHROPIC_FOUNDRY_API_KEY" \
    -F 'files[]=@/path/to/file'
```

Note the `/anthropic` segment before `/v1/skills`, which the AWS address lacks.